Ladder is the field in an On-Call Kit paging-log entry that traces escalation after a page. In Anthropic's anthropics/oncall-kit template, it records the time of the page and the time a human acknowledged (acked) it. If no ack arrives by the deadline, it instead records a single escalation to a group and then the terminal step taken. The template's wording for these paths is:

```
paged 02:14 → acked 02:19 by a human / no ack by {{02:29}} →
  escalated once to @{{group}} → terminal step taken: {{…}}
```